A wedding-planning assistant answers a one-line question about the guest count, and the request is enormous. It is connected to calendar, email, spreadsheet and payment MCP servers, though on most days it uses only the guest list, the budget sheet and the vendor lookup.

Every tool definition attached to a Claude API request counts as input on every turn, whether or not Claude calls the tool, and a few MCP servers add up to hundreds of definitions. The fix is tool search with deferred loading: mark the extra tools `defer_loading` and put them behind tool search, so that their definitions load only when needed.

Deferring everything is the wrong extreme. The 3 to 5 most used tools should stay loaded so that Claude can call them without searching first. Here, those are the guest list, budget sheet and vendor lookup.